**Self-test: three statements about Claude Sonnet 5.5, true or false**

Decide on each statement before reading the explanation below it.

**Statement 1.** *The system prompt behind Claude Sonnet 5.5 on claude.ai is unpublished.*

False. On claude.ai and in the Claude apps, Claude Sonnet 5.5 runs with a system prompt that anyone can read. The text sits at https://platform.claude.com/docs/en/release-notes/system-prompts/claude-sonnet-5-5.

**Statement 2.** *A colleague who wants the safety evaluations of Claude Sonnet 5.5 should be sent to the system prompt page.*

False. That page displays the prompt used on claude.ai and the Claude apps. Safety evaluations and deployment decisions belong to a different document, the Claude Sonnet 5.5 system card, at https://www.anthropic.com/document/claude-sonnet-5-5-system-card. A quick way to sort a request is to ask whether the colleague wants prompt wording or evaluation results. Wording leads to the system prompt page, and results lead to the card.

**Statement 3.** *One Claude Platform page explains model IDs, aliases and pinned snapshots together.*

True. The page is titled "Model IDs and versioning" and its address is https://platform.claude.com/docs/en/about-claude/models/model-ids-and-versions. A model ID is the string that identifies a model on a platform, and it can vary between platforms. Claude Sonnet 5.5 is `claude-sonnet-5-5` on the Claude API, Microsoft Foundry and Claude Platform on AWS. The same model is `anthropic.claude-sonnet-5-5` on Amazon Bedrock and `global.anthropic.claude-sonnet-5-5` on Amazon Bedrock (bedrock-runtime). A developer who is unsure how an alias works, or what a pinned snapshot is, finds the explanation on that versioning page.

All three statements concern Claude Sonnet 5.5, a legacy model released on September 28, 2026 that is still available. Claude Sonnet 5.6 is the current Sonnet model.